Someone adding a MicroPython app to a Cardputer-Adv can start from existing code that shows how to poll the keyboard, handle the font and follow the exit conventions. The `cardputer-buddy` skill in Anthropic's cwc-makers plugin points to the smallest example of these as the model for a new app. That example is `hello_cardputer.py`, located in `buddy/device/apps/`.